**`resumption_request_changed` (HTTP 400)**

`resumption_request_changed` is a 400 error code of the beta Claude Messages API that concerns continuing a paused request. It has two causes: the request differs from the paused request in a field that it must keep, or the appended blocks are not the complete blocks returned before the pause. The error message names the first field that differs. Send the same value, or send the complete blocks.